Totals aren't enough for Noor, a site reliability engineer whose team uses Claude Code with an API key. She wants to see each safety check as a separate record, and the session transcript doesn't list them.

OpenTelemetry events give her that view. In auto mode, a classifier checks actions before they run, and Claude Code makes its own classifier requests when the server's checks don't reach the session. To see individual requests, Noor filters the `api_request` events for `"auto_mode"` in the `query_source` attribute.

Two limits apply. The filter requires Claude Code v2.1.349 or later, so she needs to check her team's installs first. The result can also include other auto mode checks, so not every matching event is necessarily one of the classifier requests she is counting.